# Design note: the S3 bucket that the EFS setup file builds

For customer-owned storage under Enterprise Frontier Safeguards (EFS), in beta on Claude Platform, the Claude Console supplies a setup file that creates an Amazon S3 bucket in your AWS account for a workspace's Sealed Safety Data. This note records how that bucket is configured.

**Base settings.** Versioning is on and S3 Object Lock is off. Default encryption uses the bucket's KMS key, identified by its key ARN, with S3 Bucket Key enabled. Public access is blocked, and ACLs are disabled through `BucketOwnerEnforced`.

**Bucket policy.** The policy has four effects:

- Permanent deletes of object versions under `slab/` are denied.
- Requests without TLS are refused.
- Amazon S3 is allowed to deliver inventory reports.
- Any IAM role whose name begins with `anthropic-efs-` is refused, apart from this setup's own roles.

The last effect constrains your naming. Leave `anthropic-efs-` out of the names and paths of your roles, and check the role that deploys the file too.

**Inventory.** S3 Inventory produces daily reports for `slab/` and `media/`, and these land under `inventory/` in the same bucket. A second pair of reports covers those prefixes under `safeguards-data/` and lands under `safeguards-data/inventory/`.

**Cleanup.** Lifecycle rules expire the inventory reports after 14 days. Old versions under `slab/` and `media/` are deleted after 3 days, multipart uploads left incomplete are stopped after 7 days, and leftover delete markers are removed. Separate rules govern how long Transcripts and Safety Case files are kept.